**Q: Naming and description rules for a claude-for-legal marketplace entry?**

Four of the marketplace invariants that claude-for-legal takes from `claude-plugins-official` cover these fields. Invariants are rules layered on top of the schema check.

- **I2:** two plugins cannot share a name.
- **I3:** `description` must run from 10 to 2000 characters and must not start or end with whitespace.
- **I10:** neither `name` nor `description` may contain hidden Unicode, such as zero-width characters or bidi controls.
- **I11:** `name` has to match this pattern:

```
^[a-z0-9][a-z0-9-]{1,63}$
```

The pattern allows lowercase letters, digits and hyphens, requires a letter or digit as the first character, and gives a total length of 2 to 64 characters. A name like `privacy-legal` fits it.